**Q: So a custom subagent file says who the specialist is, and CLAUDE.md says when to use it. Have I got that right?**

Yes, that is the division of labor in Claude Code. Custom subagents define who the specialists are, and CLAUDE.md files hold the rules for when Claude should reach for them. A subagent is an isolated Claude instance with its own context window that does a task and returns only the result. Anthropic's April 7, 2026 subagents guide describes CLAUDE.md as the place where delegation policy lives, such as a rule that every code review goes through a read-only subagent. Because Claude Code reads CLAUDE.md at the start of every conversation, the policy holds across sessions and across teammates, and nobody has to remember to ask for it.